**Interview questions for a Claude Managed Agents role, with model answers**

These questions test the basics of Claude Managed Agents (beta), Anthropic's hosted surface for server-managed, stateful agents.

*"A user clicks Run a thousand times a day. How many agents and how many sessions does your service create?"*

One agent and a thousand sessions. The flow is Agent (once) → Session (every run), and it is mandatory. The agent is created a single time, its ID is kept, and each run gets a new session that refers to the agent by that ID. A candidate who creates an agent inside the request handler has the flow wrong.

*"Where would you put the system prompt for one particular run?"*

This is a trap. A session never carries `system`, and it never carries `model` or `tools` either. All three settings live on the agent.

*"Your TypeScript code calls `client.beta.sessions.*` and contains no beta header. Is that a bug?"*

No. Managed Agents does require the `managed-agents-2026-04-01` beta header, but the SDK supplies it automatically. That automatic handling covers four groups of calls:

- `client.beta.agents.*`
- `client.beta.environments.*`
- `client.beta.sessions.*`
- `client.beta.vaults.*`

A strong answer states both halves: the header is required, and the SDK has already added it for these calls.

*Scoring.* Give full marks to a candidate who can name the three settings that belong to the agent, say which object is created per run, and quote the header value with its date.